One skill lookup in Hana's Terraform configuration needs an extra beta header value, and she would rather not change the provider settings that her whole research team shares. She also wonders whether setting a value on the lookup would wipe out the shared ones.

In the Anthropic Terraform provider, which is in public beta, the `anthropic_beta_skill` data source reads a Skill and accepts an optional `betas` argument. It is a list of strings, and its values are sent in the `anthropic-beta` header. They go out in addition to the `betas` set on the provider, so the team's values remain in place and hers are added to them.

```hcl
data "anthropic_beta_skill" "analysis" {
  skill_id = var.skill_id
  betas    = var.extra_betas
}
```

Here `var.extra_betas` is her own variable holding a list of strings. Because `betas` is optional, she leaves it out of her other lookups.